A beekeeping app's hive advisor runs on Claude Haiku 4.5. It reads a hive-weight sensor and then an inspection log, and its developer wants it to stop and consider a sudden weight drop before deciding what to fetch next.

That behavior is interleaved thinking: reasoning that happens between tool calls, after a tool returns and before the next call or the answer. On the Messages API, Claude Haiku 4.5 offers it only in beta, and the request needs two ingredients at once:

1. Extended thinking, which is deprecated.
2. The beta header `interleaved-thinking-2025-05-14`.

Neither one is enough alone. Claude Opus 4.5 has the same pair of requirements. If the hive advisor can change models, Claude Haiku 5.5 on the Claude API has interleaved thinking with Available status, on by default on the Messages API as part of adaptive thinking.